`mime_type` and the file name of a Claude Enterprise file in the Compliance API can still describe the format of the document that the user uploaded, even when claude.ai stored something else, such as extracted text. `size_bytes` and `md5` work differently: they always describe the stored content, not the upload. Because the name and declared type can mislead, determine a file's format by inspecting the bytes that the download returns.